**Q: Suppose a Claude Code mod's HTTP requests are refused. Could it just launch another program and reach the internet that way?**

Yes. A mod (a plugin that runs code inside Claude Code) can start a program with `$.process.run`, and that program reaches the network with the user's own access. Nothing in the set of network controls discussed for mods covers it: your organization's WebFetch policy, `CLAUDE_CODE_DISABLE_WEB_FETCH`, `WebFetch` deny rules, an `http.fetch` hook in a policy mod, and `CLAUDE_CODE_DISABLE_NONESSENTIAL_TRAFFIC` all leave such a program alone. Mods aren't sandboxed, so to limit a user's mod, keep it from loading with `allowManagedModsOnly` in managed settings or handle its calls in a policy mod of your own.